The protected health information checkbox is a required step that the Claude Console shows each time Enterprise Frontier Safeguards (EFS) is turned on for a workspace, but only for some organizations. On Claude Models on Google Cloud (Anthropic managed), it applies to an organization that already has access to the EFS beta and has both a Legacy Zero Data Retention (ZDR) arrangement and a Business Associate Agreement (BAA) with Anthropic.